# The Zoom Video SDK for Windows in the Zoom plugin's skill

Anthropic's knowledge-work-plugins repository on GitHub includes a partner-built Zoom plugin, a Claude plugin for planning, building and debugging Zoom integrations. One of its skills, named `video-sdk/windows`, covers the Zoom Video SDK for Windows. The skill's description presents the SDK as a "C++ integration for video sessions, raw audio/video capture, screen sharing, recording, and real-time communication".

Although that description leads with C++, the skill names two language routes. Developers can build custom video applications on Windows with C++ or through C#/.NET integration.

The skill's feature list has five entries. The first is full video session control. The second, raw audio/video capture, lets an application take media out of a session, and the skill names two formats for it: PCM for audio and YUV I420 for video. The third runs in the opposite direction. Raw media injection, which the skill labels "virtual audio/video", puts media into a session. The fourth entry pairs cloud recording with live streaming.

The last entry concerns where the SDK runs. Under the heading of multi-platform support, the skill lists three processor architectures: x64, x86 and ARM64.

The overview page for the skill, `windows.md`, is short and defers to two companion files for detail. `SKILL.md` is the complete Windows development guide, and `references/windows-reference.md` holds the complete API documentation.